**`UserProfiles.List` and `UserProfiles.Delete` (Anthropic Go SDK, beta)**

`client.Beta.UserProfiles.List` calls GET /v1/user_profiles and returns a cursor page of `anthropic.BetaUserProfile` values; it takes `anthropic.BetaUserProfileListParams` after the context. `client.Beta.UserProfiles.Delete` calls DELETE /v1/user_profiles/{user_profile_id} for a given `userProfileID` and returns `*anthropic.BetaDeletedUserProfile`. The Anthropic Go SDK places both methods in its beta namespace.

```go
client.Beta.UserProfiles.List(ctx context.Context, params anthropic.BetaUserProfileListParams) (*pagination.PageCursor[anthropic.BetaUserProfile], error)
client.Beta.UserProfiles.Delete(ctx context.Context, userProfileID string, body anthropic.BetaUserProfileDeleteParams) (*anthropic.BetaDeletedUserProfile, error)
```